Two products at one company use Claude account login: a one-visit parking-permit kiosk and a commuter app that keeps people logged in. Logging out sends the access token for revocation in both, yet the kiosk's response always lists nothing under `revoked_connection_ids`.

The difference is the `offline_access` scope. In signing in with Claude, a Beta Service whose behavior can change, a sign-in that includes `offline_access` makes a sign-in connection between the person and the app. A sign-in without it makes none.

The kiosk never requests `offline_access`, so it has no connection to end. Sending its access token as `token` ends only that token, and an empty `revoked_connection_ids` is the expected result. The commuter app does request the scope. Sending its newest refresh token, or the access token that came with it, ends the connection and all of its access and refresh tokens.